**Q: In Clinical Trial Forecast, I assume "total" for a group search done by web search is just the number of trials Claude found?**

No, it is null. When Anthropic's Clinical Trial Forecast skill builds a group's registry search from web search, in a run with no registry connector and no web fetch, Claude records these values:

```json
"source": "web search",
"total": null
```

It also adds a note saying the list is incomplete. In runs that do reach the registry, "total" holds the registry's own total for the query. The skill states that web search alone cannot list a registry search completely.